The Intuit QuickBooks plugin for Claude, announced on December 7, 2026, lets users catch up on their books. It does this through three tasks: categorizing transactions, matching those transactions with invoices and bills, and reconciling the user's accounts with their bank statements. It is the replacement for the older Intuit QuickBooks connector.